TPM is short for tokens per minute, and its companion abbreviation RPM is short for requests per minute. Both appear in Claude API rate limits. RPM counts how many requests an organization sends within a minute, while TPM counts the tokens within a minute. Every usage tier, the level that groups an organization's limits, sets a maximum for each of the two measures.